**Side by Side: `requires_action` and `budget_reached` in Claude Managed Agents**

Most of the time a Claude Managed Agents session is easy to talk to. It takes events whether its status is `running` or `idle`, queues incoming messages, and works through them in order. Two kinds of stop are stricter, and both show up under the same status.

The `idle` status alone cannot separate them from an ordinary pause. An idle agent might be waiting for a `user.message`, might be blocked on a `user.custom_tool_result` or `user.tool_confirmation`, or might have reached the session's budget cap. The `stop_reason` attached to the idle state says why the agent stopped.

| | `requires_action` | `budget_reached` |
|---|---|---|
| Why work stopped | The session is waiting on the client | The session is paused at its budget |
| Settle events | Accepted | Accepted |
| `user.message` | Not accepted, except that with async tools it usually is | Not accepted, because it would start new work |

A settle event resolves work that is already in progress instead of starting something new. There are four of them, and the list is identical for both stops:

- `user.tool_confirmation`
- `user.tool_result`
- `user.custom_tool_result`
- `user.interrupt`

The two stops therefore differ in cause and in one exception. The allowance for `user.message` under async tools concerns a session that is waiting on the client, and it is stated as "usually", so a client should not count on it in every case. A session paused at its budget stays limited to the four settle events.